**`managed-config.txt` confirms that server-side Auto mode checks are off**

`managed-config.txt`, a file in Claude Desktop's exported diagnostic report, confirms whether `inferenceGatewayAutoModeServerChecks` is off on a device that uses an LLM gateway. A change to that key takes effect once each user quits and reopens Claude Desktop. To check a device, go to **Help > Troubleshooting > Generate Diagnostic Report**, select **Export to file**, and open the saved `.zip` file. With the setting off, the file lists this line:

```
inferenceGatewayAutoModeServerChecks = false
```